After months of daily use, Kofi no longer needs the hints that cycle past while Claude works, such as "Use plan mode to prepare for a complex request before making changes." He finds the changing text distracting.

These are Claude Code's spinner tips, short notes about Claude Code features that rotate in the spinner line. The `spinnerTipsEnabled` setting controls them. It is a Boolean that defaults to `true`, works in any settings file (user, project, local, or managed), and appears in `/config` as **Show tips**. To hide the tips, Kofi writes:

```json
{
  "spinnerTipsEnabled": false
}
```

The switch hides all tips, not only the built-in ones. If his team adds custom reminders through `spinnerTipsOverride`, the key for adding your own tips, he will stop seeing those as well.